**Decision Guide: Does Ask Analytics Fit Your Question?**

Ask Analytics connects Claude to Rystad Energy's analytics library. Four checks show whether it suits a given task.

**Do you have the required access?** Two conditions apply together: the Rystad Energy subscription must be active, and it must include the Ask Analytics entitlement. Users who meet both sign in with their existing Rystad credentials.

**Is the topic within the library's coverage?** The library spans oil and gas, power and renewables, supply chain, energy transition and macro. Within those areas it holds forecasts, data commentary, market insights and research reports. The typical questions in the Claude marketplace listing illustrate the range: Rystad's publications this year on floating offshore wind costs, a summary with sources of how Rystad sees Brent price drivers for 2027, and recent reports covering LNG supply in Asia.

**Do you want Rystad's view in particular?** When a user poses a plain-language question, Claude locates the most relevant Rystad documents and supplies dates and references for them. According to the listing, the result is an answer grounded in Rystad analysis instead of general web content. A request for what Rystad has published or concluded matches that design.

**Do the available tools cover the need?** The connector provides two, `get_relevant_documents` and `get_latest_sync_date`. A task that consists of retrieving Rystad documents or checking the library's last sync falls within them.